Noor teaches programming workshops with Claude Code on a projector. Long absolute file paths in Claude's replies wrap badly on the screen, and she wants them shortened for the audience without confusing Claude about where files are.

A `MessageDisplay` hook fits. It is a handler that Claude Code runs while assistant message text streams, and it can return `displayContent` inside `hookSpecificOutput` to replace the text shown on screen:

```json
{
  "hookSpecificOutput": {
    "hookEventName": "MessageDisplay",
    "displayContent": "I updated src/app.ts."
  }
}
```

The change is display-only. The transcript keeps the original text, and so does what Claude sees, so Claude keeps working with the full paths. For the same reason, `displayContent` won't help if Noor wants the saved transcript altered.